MGT Quoting, a Claude marketplace plugin for licensed insurance agents, handles quotes for MGT small-business commercial insurance but stops short of completing a sale. With the plugin, Claude doesn't bind coverage, which means putting the insurance in force, and it doesn't take payment. Every quote produced this way stays subject to MGT underwriting review.